Code that needs to tell expiring files from non-expiring ones in the Claude Files API can test for `null`, provided it uses `client.files` without a beta header. That test misses files when the request carries `files-api-2025-04-14`, since such requests receive the expiry field only for files that have an expiry. The field is `expires_at`, read below in TypeScript from `uploaded`, the result of `client.files.upload`:

```typescript
if (uploaded.expires_at === null) {
  console.log(`${uploaded.id} has no expiry`);
}
```